The owner of a hotel booking chatbot wants an automated loop to improve its prompt, but she insists on seeing each edit before money is spent testing it. So far she has been interrupting runs by hand.

The `/claude-api hillclimb` loop, which changes a Claude-powered app and reruns a fixed eval round after round, has a setting for this: `approve_each_round`. When it is set, the loop shows the round's diff and a one-line rationale, then waits for a yes before running the eval.

A no is still part of the history. It counts as a reverted round, and her reason is recorded in that round's `change.md`. If she turns down an edit because it makes the chatbot too pushy about room upgrades, that explanation stays on disk alongside the other rounds.